Support, inbound sales, product feedback analysis and codebase improvement with Claude Code are internal areas where one software startup has Claude powering agentic workflows, beyond its customer-facing product. The same company puts Claude in the main agent that builds products for users, in that agent's subroutines and in its own development processes. This breadth of use is described in Anthropic's customer case study on Anything.